**Q: What is the MCP Connections - Automations.app plugin, and what's it meant to help with?**

It is a plugin listed in the Claude marketplace and made by Automations.app. The listing describes it as a set of 12 MCP connection skills. Together they cover remote servers, OAuth, API keys, tool discovery, scoped agent access, safe gateway mapping, troubleshooting and revocation. Skills named on the listing include mcp-agent-connection-plan, mcp-auth-method-selection, mcp-error-and-rate-limit-triage, mcp-gateway-mapping, mcp-oauth-connection-review and mcp-read-only-tool-review. Most of those six are described as planning, choosing or reviewing some part of an MCP connection, while mcp-error-and-rate-limit-triage diagnoses failed connections and approved reads.